**I'd like to check which tools my Bedrock agent has and what permissions they carry. What does that part of the Managed Agents response look like?**

Look at the `tools` array. In the example response of the Get Agent (Amazon Bedrock) endpoint in the Claude API beta, it holds an `agent_toolset_20260401` entry and an `mcp_toolset` entry:

```json
"tools": [
  {
    "configs": [],
    "default_config": {
      "enabled": true,
      "permission_policy": {
        "type": "always_ask"
      }
    },
    "type": "agent_toolset_20260401"
  },
  {
    "configs": [],
    "default_config": {
      "enabled": true,
      "permission_policy": {
        "type": "always_ask"
      }
    },
    "mcp_server_name": "example-mcp",
    "type": "mcp_toolset"
  }
]
```

Each entry has a `configs` array and a `default_config` with `enabled: true` and a `permission_policy` of type `always_ask`. The `mcp_server_name`, `example-mcp`, matches the `name` of a server in the response's `mcp_servers` array.